Lot records for a run of castings have a gap, and the production manager would like the count of parts on hold to stay small. He hopes the write-up will cover only the pallets that are known to be bad.

In Anthropic's Claude for Manufacturing plugin, the `inspection-to-capa` skill points the other way. The suspect scope is the extent of material treated as possibly affected by a nonconformance. When traceability is incomplete, the skill tells Claude to widen that scope and to say why. Its instruction is direct: "Never narrow it to make the number look better."

For the castings, the nonconformance report would therefore carry a wider scope along with the traceability gap that caused it. The suspect scope is one of four things a quality owner confirms at Gate 1, after step 2.